**Q: Arrow keys nudge some things on my Claude Slides slide but not others. The shape I added moves fine, yet another object won't budge. What gives?**

The stuck object is part of the slide's layout, and the layout decides its position. In Claude Slides, the arrow keys move only free-standing objects, meaning those that the layout doesn't place for you. For a layout object, ask Claude to move it.

With a free-standing object selected, the arrow keys move it, and holding Shift makes the steps smaller. The ] key brings the object to the front and [ sends it to the back. Those stacking shortcuts are also limited to free-standing objects, and all of these keys are the same on Mac and Windows.